A contractor estimating work on a virtual-events app for Windows asks how many callback functions she must write before her own meeting window can receive notifications. The Custom UI example for the Zoom Meeting SDK, in the Zoom plugin of anthropics/knowledge-work-plugins, names three event listener interfaces, each with required virtual methods. `ICustomizedUIMgrEvent` has 3, `ICustomizedVideoContainerEvent` has 6, and `ICustomizedShareRenderEvent` has 3. The example points to an Interface Methods Reference for the full list of those methods. It attaches a listener to the Custom UI manager, the video container and the share render (which displays shared screens) with `SetEvent`:

```cpp
pCustomUIMgr->SetEvent(&myUIMgrEventListener);
pVideoContainer->SetEvent(&myVideoContainerEventListener);
pShareRender->SetEvent(&myShareEventListener);
```

The video container's interface is the largest of the three, with twice as many required methods as either of the others.